**Test plan: verifying thinking retention in a multi-model Claude service**

*Scope.* Our analysis service calls Opus and Sonnet models through the Claude API. This plan covers thinking block clearing, the `clear_thinking_20251015` strategy of context editing (beta, header `context-management-2025-06-27`), which manages `thinking` blocks from earlier assistant turns.

*Background on defaults.* A request without the strategy falls back to a default that depends on the model version. Claude Opus 4.5 and later retain all prior thinking, as do Claude Sonnet 4.6 and later. Claude Opus 4.1 and earlier, and Claude Sonnet 4.5 and earlier, retain thinking only for the turn in progress.

*Test 1: the strategy is always present.* Inspect every outgoing request and assert that it includes `clear_thinking_20251015` with `keep` set explicitly. The strategy overrides the per-model default, and code that spans model classes should state its own value instead of inheriting one.

*Test 2: fixtures contain complex turns.* One assistant turn is not necessarily one block. A turn can hold several content blocks, as happens with tool use, and several thinking blocks, as happens with interleaved thinking. Include a fixture with a tool-using turn and another with multiple thinking blocks, so that no helper assumes a single block per turn.

*Test 3: the `keep` value matches the goal.* Run the same long analysis with a generous setting and with an aggressive one. Retaining more thinking blocks maintains reasoning continuity, and clearing more of them frees context space. Record which of the two outcomes the product needs, then fix the `keep` value in configuration.